**Initialize command in the deployment workflow example**

The initialize command opens the deployment workflow example in advanced-workflows.md, part of the plugin-dev plugin's command-development skill. This Claude Code slash command declares `argument-hint: [environment]` and `allowed-tools: Write, Bash(git:*)` in its frontmatter. It writes YAML state with six fields to `.claude/deployment-state.local.md`. Here `$1` is the first argument, and `` !`...` `` runs a bash command.

```yaml
---
workflow: deployment
environment: $1
branch: !`git branch --show-current`
commit: !`git rev-parse HEAD`
stage: initialized
timestamp: !`date -u +%Y-%m-%dT%H:%M:%SZ`
---
```